# Three Kinds of Pinning for Local MCP Servers

To pin something is to fix it at a known state so that it cannot change unnoticed. For a Model Context Protocol (MCP) server running locally, three different things can be pinned, and each pin covers a different amount.

The first is the package version. Choosing a specific release over `latest` stops a compromised future release from arriving through an auto-update. The cost is that fixes stop arriving too, so a version pin needs a deliberate habit of updating. When an advisory is published for the release you pinned, you stay exposed until you move the pin.

The second is the dependency tree. A version pin passed to a launcher such as `npx` or `uvx` fixes the top-level package alone. Its transitive dependencies, meaning the packages that its packages depend on, are typically resolved afresh at install time, and that is where a compromised dependency gets in. A container image referenced by digest freezes the whole tree:

```
image@sha256:...
```

The third is the set of tool definitions. While running, a server sends the client the names and descriptions of its tools, and the connected model reads that text as instructions. This makes the definitions untrusted input and an injection surface that review at install time does not reach. A server can also change them quietly after approval, which is called a rug pull, and package pinning does not cover it. Some clients record the definitions when you first approve a server and ask again if they differ later. MCP does not require clients to do this, so it is a feature to look for when picking one.